**Q: I work in governance, risk and compliance, not on the SOC floor. Am I right that the Anthropic and Tenex security workshop is still meant for people like me?**

You are right. "Claude for Security Leaders: Cyber 101 Virtual Workshop with Tenex" is aimed at security leaders and practitioners who are new to using Claude for security work, and governance, risk and compliance is one of the fields it names. The list of named fields is:

- Security operations and incident response
- Application and product security
- Cloud and infrastructure security
- Identity and access management
- Vulnerability management
- Governance, risk and compliance

No coding experience is needed for any of these attendees.